Preserved thinking is the Claude Platform feature that decides, on Claude models that run the prefix check, whether a thinking block from an earlier turn can still be used when your code sends it back. The prefix check verifies that the content ahead of a block hasn't changed. Usable blocks let Claude continue from reasoning it already did. They remain in the context and count as billed input. To keep them usable, return each assistant turn in precisely the form the Claude API produced it.